Keisha asks Claude to install a Python library in a Claude Code cloud session, and the download can't reach the package registry. At her last job she would have fixed that herself in the environment's settings. Her current organization has the unified HIPAA configuration applied, so the fix starts with someone else.

Under that configuration, an Owner has to allow a domain that a cloud session can't reach. Keisha sends an Owner the domain, the cloud environment her sessions run in, and the procedure that matches it. The environment matters because the steps differ. For **Default** and other personal environments, the Owner works under **Allow network egress** at **Organization settings > Capabilities**. For a shared environment, the Owner edits that environment on the **Cloud environments** page in admin settings, since shared environments don't get the domains allowed for personal ones. Keisha then starts a new session, having saved **Limited** first if the environment is personal.